As of 2026-02-20, no live run had exercised the prompt rule telling Anthropic's re:Invent 2025 coding agent to wait for its AWS CDK deployment before writing handlers. Because edge cases could remain, the project's onboarding guide asked developers to check CloudWatch during the following live run for signs of SSM Parameter Store polling. The guide, ONBOARDING.md in riv2025-long-horizon-coding-agent-demo, called this the CDK-first deployment flow and identified the commit holding the prompt changes as `3744400`.